With the SDK tool runner for the Claude API (in beta), you can alter a tool result after the tool has run and before the result travels back to Claude. The tool runner is the SDK helper that loops over Claude's tool calls for you. Typical edits transform the tool's output or add metadata, such as `cache_control`, which turns on prompt caching for that result. Not every SDK allows this. The C# runner currently offers no support for modifying tool results, and the Go runner exposes no hook for the outer `tool_result` block.